**Nothing to enable, only a level to choose**

There is no on/off switch for the control that trades thoroughness against token efficiency in the Claude Messages API. On supporting models such as Claude Opus 5.6 it is permanently active, and the only question is which level a request runs at. Leaving the value out hands that choice to the model's default. Supplying it takes one argument in the Python SDK's `client.messages.create` call, for example `output_config={"effort": "medium"}`. The field being set is `output_config.effort`.